The Databricks Genie connector supports follow-up questions through a conversation id. Claude uses the connector to send natural-language questions to Databricks Genie over MCP, and passing the id along with a later question keeps that question in the same context as the earlier exchange. The Claude marketplace listing gives the instruction as: "Pass a conversation id to ask follow-ups in the same context."